`token_endpoint` and `client_id` are locked as soon as a Claude Managed Agents vault credential (beta) is created, and so are `mcp_server_url` and `secret_name`. These four are the structural fields, and an update cannot change them. To use a different value for any of them, archive the existing credential and create a new one. Archiving purges the secret payload and frees the credential's key (`mcp_server_url` or `secret_name`) for a replacement.